**Q: Beginner here. Which moments can I typically hook into from a Claude Code subagent's own file, and what do I match on?**

Three hook events are the most common in subagent frontmatter:

| Event | Matcher input | When it fires |
| :- | :- | :- |
| `PreToolUse` | Tool name | Before the subagent uses a tool |
| `PostToolUse` | Tool name | After the subagent uses a tool |
| `Stop` | (none) | When the subagent finishes |

The matcher selects which tool calls trigger a hook, for example `"Bash"` or `"Edit|Write"`. `Stop` has no matcher input, and it is converted to `SubagentStop` at runtime. Frontmatter hooks run only while that subagent is active, and a project-level subagent's hooks require accepting the workspace trust dialog for the folder containing the agent file.